A cartographer wants feedback on a scanned map and points Claude Code at the 300MB original. The read fails:

```
File is too large to read as an image (the limit is 128MB)
```

Claude Code cannot read a file over 128MB as an image. Hoping to sidestep the size, he streams the picture through a pipe and gives Claude that path. A second message appears, with his path in place of `<path>`:

```
Cannot read this as an image: <path> is a pipe or a device
```

That is a separate restriction: Claude Code does not read a pipe or a device as an image either. To stay clear of both errors, he exports a smaller copy of the map, well under 128MB, saves it as an ordinary file, and gives Claude that file's path.